Dele's music lesson site has a bug: when the teacher switches on a camera mid-call, the student sees nothing, and when it goes off, a stale picture stays on screen.

What he is missing is the `peer-video-state-change` event of the Zoom Video SDK for Web. It fires when a remote participant starts or stops video, and its payload names the `action`, either `'Start'` or `'Stop'`, and the `userId` of that participant. The events reference in the Zoom plugin (a partner-built plugin in Anthropic's knowledge-work-plugins repository) labels this event **Critical** and says: "Use this to render/remove remote videos."

```typescript
client.on('peer-video-state-change', (payload: {
  action: 'Start' | 'Stop';
  userId: number;
}) => {});
```

Dele renders the video for `userId` when `action` is `'Start'` and removes it when `action` is `'Stop'`.